A web designer keeps thinking mode on in Claude Code, but her next request is trivial: swap one color code for another across some stylesheets. She wants to skip the thinking for now without making a lasting change.

Claude Code 1.0.115 added a way to do that from the prompt. Typing `/t` in the prompt temporarily disables thinking mode. That release also improved the thinking mode display with enhanced visual effects.

A second change touches text substitutions like hers. Version 1.0.117 added the `sed` command to the auto-allowed commands in acceptEdits mode. The addition is tied to that mode, so she needs to be in acceptEdits mode for it to apply.